**Q: Couldn't an MCP server skip all this and have one tool that waits on the workflow until it's done?**

It could, under one condition. SEP-1686, the Model Context Protocol (MCP) tasks proposal created on 2025-10-20, acknowledged that when active task polling is not needed, a server can fully wrap a workflow API in a single tool call that polls for the result on the server side.

The proposal counted this as an undesirable implementation cost: an MCP server wrapping an existing workflow API in this way exists only to poll other systems. The approach also does not help when the client needs to check on progress itself, since MCP clients at that time had no way to explicitly request a tool call's status.